Printing the ID, status, and update time of every Safety Case that changed since `2026-11-23T18:15:34Z` takes one call and one loop in Python. This code uses Claude API credentials for the beta Safety Cases API (Compliance API). On Claude Platform on AWS or Claude Models on Google Cloud (Anthropic managed), substitute your own credentials and base URL.

```python
import os
import anthropic

client = anthropic.Anthropic(api_key=os.environ["ANTHROPIC_ADMIN_KEY"])
cases = client.beta.compliance.review.cases.list(
    updated_at_gte="2026-11-23T18:15:34Z",
    order_by="updated_at",
    order="asc",
    limit=100,
)
for case in cases:
    print(case.id, case.status.type, case.updated_at)
```

The output can exceed 100 cases, since iteration pulls further pages automatically and the `limit` argument of `cases.list` is only a page size.